`trajectory/scores.tsv` is written identically by both eval report builders that the Claude API skill defines under `shared/evals/report/`: `build-report.mjs` and `build-report-lite.mjs`. Their input is shared too, since each reads the same flow directory, `.claude/hillclimb/<flow>/`, where the eval's results are stored. The report that comes out is the deliverable of the Claude app eval, and it takes the place of any HTML index written by hand.